Ahmed trains new staff at a travel agency. He wants to pull up the recordings from one particular customer interaction for coaching, and separately to clear out everything recorded on a practice line his trainees used.

The Zoom Contact Center API can list and delete recordings at both levels, per engagement and per queue. GET lists and DELETE removes on each path:

```
GET    /contact_center/engagements/{engagementId}/recordings  listEngagementRecordings
DELETE /contact_center/engagements/{engagementId}/recordings  deleteEngagementRecordings
GET    /contact_center/queues/{queueId}/recordings            listQueueRecordings
DELETE /contact_center/queues/{queueId}/recordings            deleteQueueRecordings
```

For coaching, `listEngagementRecordings` takes the engagement's ID. For the practice line, `listQueueRecordings` shows what is there and `deleteQueueRecordings` deletes queue recordings. In the Zoom plugin's Contact Center reference in anthropics/knowledge-work-plugins, the engagement pair is filed under the Recordings tag and the queue pair under the Queues tag.